The Activity Feed of the Compliance API is where you read Access Transparency events, the records of someone at Anthropic viewing your data. On Claude Platform, getting them takes two steps. First, set up the Compliance API and create a key that can read the Activity Feed, either a Compliance Access Key or an Admin API key. Second, read the `anthropic_access` events from the feed. Claude Platform on AWS is the exception, because requests there are signed with AWS credentials instead.